**Q: As I understand it, Claude Code Action v1.0 no longer wants me to say whether it runs as "tag" or "agent". Correct?**

Correct. In v0.x you chose the behavior with the `mode` input, writing `mode: "tag"` for a workflow that answers @claude mentions or `mode: "agent"` for an automation workflow. Claude Code Action v1.0 deprecates that input because the action now chooses the mode automatically based on context. The migration guide lists `mode` among the breaking changes with the replacement "Auto-detected". If a `prompt` is provided, the action runs in automation mode. If there is no `prompt` but @claude is mentioned, it runs in interactive mode.